The proposal-builder skill in Anthropic's Small Business plugin defines a gap as information missing from discovery (what the owner captured about a customer's job) that would change the price. Its discovery extraction reference says every gap resolves one of two ways, and never a third. Claude either asks the business owner for the answer, or it makes an assumption and puts that assumption in writing. Guessing silently is ruled out.